**ZDR org, artifacts enabled. Does every type work, and do we get them inside Claude Code too?**

Not every type, and not inside Claude Code. For a Claude Enterprise organization with Zero Data Retention (ZDR) for Claude Code, most artifact types work once an Owner has turned artifacts on, but Claude Docs is an exception and does not work. The second limit concerns where artifacts appear. Although the ZDR arrangement is for Claude Code, artifacts are not available in Claude Code itself. According to Anthropic's Claude changelog, these organizations use artifacts in chat and in Claude Cowork on desktop.